**Q: I've written thorough JSDoc comments above each tool in my TypeScript MCP server, so the model will pick those up and I can keep `description` to a few words, right?**

No. JSDoc comments are not extracted. According to the Node/TypeScript v2 guide in Anthropic's mcp-builder skill, the tool's `description` is what the model reads to decide when and how to call the tool, so the explanation has to be there. The guide asks for four things in it: what the tool does, what it returns, when to use a sibling tool instead (another tool on the same server), and one or two example requests.